**Q: How do I check whether one of my Managed Agents is set up the way Anthropic's security guidance describes?**

Use the `managed-agents-secure` subcommand of the `/claude-api` skill that is bundled with Claude Code. Type it at the Claude Code prompt, in this form:

```text
/claude-api managed-agents-secure [<agent-id>]
```

It reads the settings of one Managed Agent and reports where they match the "Secure your Managed Agents deployment" guide and where they differ from it. The result is a report on that single agent's settings.

There are two requirements: Claude Code v2.1.304 or later, and the `ant` CLI.